**Windows on ARM64 and launching one session inside another**

Users of Windows machines with ARM64 processors got native binary support for Claude Code on February 13, 2026, under the platform name win32-arm64. On the same date, attempts to start Claude Code from within an existing Claude Code session became subject to a new guard. The release that carried both additions was version 2.1.41.